**I'm new to Claude Code, and someone told me that when it launches another agent in the middle of my session, I don't have to sit and wait for it to finish. Is that true?**

Yes, with two conditions. In Claude Code's interactive sessions, agent spawns that aren't teammates run in the background by default, so you can keep working while they go. An agent spawn is Claude Code starting another agent, such as a forked subagent started with `subagent_type: "fork"`, which inherits the full conversation and its prompt cache. The background default covers interactive sessions specifically, and it applies only to spawns that aren't teammates. Within those limits, the launched agent does its job while you continue with your own work in the session.